**What's Claude Tag, and what did Slack have to do with it?**

Claude Tag lets teams hand work to @Claude in any channel, and Slack was its launch partner. Anthropic's Salesforce case study, originally published Oct 26 2026, mentions it among the ways Claude reached beyond Salesforce's engineering teams. The study lists it separately from two other links between Slack and Claude: Slackbot, the AI assistant built into Slack, which Claude powers, and the Slack MCP in Claude Enterprise, which lets employees pull Slack context into Claude and act on it directly.